The owner of a regional brewery argues that a new soda brand with a similar name can't be a problem because soda isn't beer. Her lawyer wants a checklist that shows what else matters. The trademark mode of the `infringement-triage` skill, in the ip-legal plugin of Anthropic's claude-for-legal repository, lists eight confusion factors for Claude to walk:

- Similarity of marks in sight, sound, meaning and commercial impression
- Similarity of goods or services
- Channels of trade
- Consumer sophistication
- Strength of the senior mark
- Intent
- Actual confusion
- Likelihood of expansion, or bridging the gap, meaning whether the zones overlap commercially

The second factor speaks to her point directly. The skill describes it as an "expected-source test, not identity," so the goods need not be identical for the factor to be in play. Claude flags what cuts each way and leaves the conclusion to the attorney.